**"Two turns, never one" in the floor view**

"Two turns, never one" is the rule by which the Claude for Manufacturing `daily-production-report` skill sets up a floor layout. Turn 1 presents the proposed layout and asks; turn 2 saves it. The plugin's `onboarding` skill and `shared/approval-gates.md` apply the same rule. A yes extends only to the matches between drawing label and data asset that were shown, with both spellings. The setup turn is attended and happens once per site. It starts when the user attaches a floor plan, or requests a floor view while no layout is on file.